**`claude-opus-5-6` with adaptive thinking in curl**

`claude-opus-5-6` is the model ID for Claude Opus 5.6. A raw HTTP call that uses adaptive thinking on it carries three headers and no `anthropic-beta` header. The `thinking` object holds the type and `display`, while effort lives in `output_config`.

```bash
curl https://api.anthropic.com/v1/messages \
  -H "Content-Type: application/json" \
  -H "x-api-key: $ANTHROPIC_API_KEY" \
  -H "anthropic-version: 2026-10-21" \
  -d '{
    "model": "claude-opus-5-6",
    "max_tokens": 16000,
    "thinking": {"type": "adaptive", "display": "summarized"},
    "output_config": {"effort": "high"},
    "messages": [{"role": "user", "content": "What is 27 * 453?"}]
  }'
```